The `/analyze` skill in Anthropic's Data Analyst plugin sets a short format for quick answers, its term for questions about a single metric, a simple filter or a factual lookup. Claude is told to state the answer directly along with relevant context. It should also include the query it used, either collapsed or in a code block, for reproducibility.